**Requirements first, tests second**

Code built from the requirements and the right algorithm generalizes, while code shaped around test cases may not. For that reason a coding prompt for current Claude models (Claude 4.6 and later, Claude Haiku 4.5) can describe tests as a check on correctness rather than the definition of the answer, and request a principled implementation in line with best practices and software design principles. It can end on the desired result:

```text
The solution should be robust, maintainable,
and extendable.
```

All of this guidance appears in Anthropic's sample prompt against hardcoding to tests.